Changing only the model ID in this Python call for Claude Opus 5 produces a 400 error on Claude Opus 5.6:

```python
client.messages.create(
    model="claude-opus-5",
    max_tokens=16000,
    thinking={"type": "disabled"},
    messages=[{"role": "user", "content": "..."}],
)
```

Claude Opus 5.6 always thinks, so the `thinking` line has to be deleted or its type set to `"adaptive"`. If the line was there to cut token use, `output_config={"effort": "low"}` minimizes thinking instead. The error is recognizable by its full text:

```text
"thinking.type.disabled" is not supported for this model. Use "thinking.type.adaptive" and to minimize thinking, set "output_config.effort" to "low".
```